**Direct Claude API calls and Google Cloud**

Calls to `api.anthropic.com` made with an API key fall outside both Claude offerings on Google Cloud: they are not Claude Models on Google Cloud (Anthropic managed), and not Claude Models on Google Cloud (Google managed). Such calls can be moved to the Anthropic managed offering by following its steps for moving from an existing Anthropic organization.